One backend at a freight-booking startup serves both a streamed chat window and an overnight batch script that waits for whole replies. Server-side trimming is on for both, and the developer needs a log line whenever something was actually removed.

Context editing, in beta on the Claude API (header `context-management-2025-06-27`), reports this in `context_management.applied_edits`, a list of the edits applied with statistics about what was cleared. Its location depends on the mode. In a non-streaming response, `context_management` is a top-level field of the message object, next to `content` and `usage`. In a stream, it comes with the final `message_delta` event:

```json
{
  "type": "message_delta",
  "delta": {"stop_reason": "end_turn", "stop_sequence": null},
  "usage": {"output_tokens": 1024},
  "context_management": {
    "applied_edits": [
      // ...
    ]
  }
}
```

The overnight script therefore reads the message itself, and the chat handler waits for that last `message_delta`.